**Reading the draft rebalance plan table**

In Anthropic's Claude for Financial Advisors plugin, the portfolio-rebalance-review skill lays out the adjustments that would bring a household back to its target allocation in one table:

| Account | Trade | Security | Shares/$ | What it addresses | Est. Tax Impact |
|---|---|---|---|---|---|

The `Trade` column reads Buy or Sell. The `What it addresses` column describes what the trade changes, for example "brings Fixed Income back inside its band", and it never argues why the trade should be made. The table also carries totals for estimated realized gains/losses, transaction costs and before/after drift, where drift is the allocation's distance from its target.

Two cases need particular handling. If a computed share count comes out fractional, the feasibility check that precedes the final plan has Claude note the fact and suggest whole shares or, if the custodian supports one, a dollar-based order. If a tax lot has no cost basis, the `Est. Tax Impact` cell reads "— cost basis not available" and never holds an estimate. A total that would have needed the missing figure states which rows it leaves out.

The skill also fixes how many tables there are and how they are framed. Its wording is "One plan, not a menu of approaches": Claude drafts no second or third plan unless the advisor asks for one. Each row is presented as a draft for the advisor to weigh and never as a recommendation, since suitability and best execution belong to the advisor.